`agent_identity` is the block of the self-hosted Claude Managed Agents settings file that holds the issuer and signing key settings. Workload authorization grants (beta), the signed JWTs that the server trades for per-agent OAuth tokens, require an issuer and signing key that no other deployment uses. Whoever holds that key can sign as any agent. If it leaks, it goes on working until every authorization server has dropped it.